A QA engineer named Dmitri wants proof that his agent uses the team's written audit process and doesn't improvise one. In Claude Managed Agents (beta `managed-agents-2026-04-01`, on Anthropic-hosted `anthropic_cloud` environments only), skills discovered in a mounted repository's `.claude/skills/` directory are used through a read-then-follow protocol. When a request matches a skill's description, the model opens that skill's `SKILL.md` with the built-in `read` tool and then follows it, including any scripts or reference files the skill ships.

Dmitri can watch this in the session's `agent.tool_use` events. Take an agent on `claude-sonnet-5-5` with `anthropics/claude-cookbooks` mounted, asked for a notebook audit without naming any skill. Its first `read` opens the `cookbook-audit` skill's `SKILL.md`. It then reads `style_guide.md`, runs `validate_notebook.py` and scores against the rubric.